**Claude Desktop 5.11492.0 and admin console migration**

Claude Desktop 5.11492.0 is the release that devices should reach, or exceed, before they migrate to the Enterprise Admin Console. Releases older than 5.11492.0 migrate fewer of users' items. Updating the app after the migration has happened brings back few or none of the items that the older release left out, so the update comes before users sign in.